Doppel's sealed holdout set is a collection of examples that its models are never tuned against. As of December 2026, Doppel, the social engineering defense platform that uses Claude in its self-healing detection loop, reported that accuracy on this set had risen from about 90% to 97% in the last month. It also reported that benign email flagged as malicious had fallen by about 68%, with no dip in malicious recall.